`traces.max_content_bytes` is a read-only Number in the `anthropic_telemetry_destination` data source of the Anthropic Terraform provider. It gives the largest number of bytes of content that a single exported span can contain. When only the API's maximum applies, the value is `null`. Content longer than the limit is shortened to that size by the API before the span is delivered.